**Where human decisions are collected before Phase 1**

Some matters in a legacy modernization need a person's decision before the first phase begins. The code-modernization plugin gathers all of them in one list, formatted so that the person approving the plan can tick a checkbox for each. That list appears in `MODERNIZATION_BRIEF.md`, the Modernization Brief that `/code-modernization:modernize-brief` writes for a steering committee to approve, as section 7, named Open Questions.